**Q: My understanding is that the first session of the claude-quickstarts Autonomous Coding Agent Demo is mainly planning and setup. Is that right?**

Yes. Session 1 belongs to the Initializer Agent, the first of the two agents in Anthropic's Autonomous Coding Agent Demo. It does four things. It reads `app_spec.txt`, the specification of the application to build. It creates `feature_list.json`, a file containing 200 test cases. It sets up the project structure, and it initializes git.

Implementing features one by one is the job of the second agent, the Coding Agent, which takes over from session 2 onward. The `feature_list.json` file that the Initializer Agent creates is where those features are later marked as passing.